Verifying an Access Transparency transparency log (beta) happens on your own infrastructure, and no Compliance API response counts as trusted until it checks out against two anchors you hold. One is the origin, `axt.anthropic.com/<your organization UUID>`, which you derive yourself. The other is the checkpoint, the log's signed Merkle tree commitment, that you saved on your last run. Every run finishes by saving the checkpoint it verified plus a record of each verified event. Those saved items are your evidence and the point from which the next run starts.